Ten seconds separate the attempts when the TypeScript reference custom tool loop for Claude Managed Agents (beta) resends an event, and there is no cap on their number. That treatment goes to 408, 409, 429, 5xx and errors with no status, which count as 500:

```typescript
const status = error.status ?? 500;
```

An abort, an error that is not an `Anthropic.APIError`, a 401 or a 403 is thrown. Remaining statuses under 500, such as the refusal for an archived session, drop the event with a log line. These rules form the `send` helper around `sessions.events.send`, on a client built with `client.withOptions({ maxRetries: 10 })`.